**Q: iCapital vs. CAIS in the alts-brief skill: what does each supply?**

A: The alts-brief skill, part of Anthropic's Claude for Financial Advisors plugin, prepares a meeting-ready brief on a household's alternative investments, and it describes both systems as alts platform books. iCapital is described as the book of positions, valuations, cash flow and iCapital-computed performance metrics, meaning metrics that iCapital itself calculates. CAIS is described as the alts platform book for funds held through CAIS. Both are read in Step 1 of the skill alongside a third platform, Addepar, and each platform that returns data is used.